CLI sign-in replaces a legacy workspace key on Claude Platform when the code calling the Claude API runs on the developer's own computer. A workspace key is the older Developer API key type that acts as no one. Creating a personal or service account key is reserved for a narrower case: code that neither runs on your own computer nor is a workload with an identity provider. Workloads that do have an identity provider use Workload Identity Federation.